An email, a call script and a LinkedIn message are the three personalized formats that a user gets from the `compose-outreach` skill of the Common Room plugin for Claude. Common Room signals and web search hooks supply the material, and the user's company positioning shapes the wording when it is available. Enrollment of the contact in the right sequence is part of the same skill, and the RoomieAI messages involved can be reviewed and edited beforehand.